Typing a chat command lets the IT lead at a chain of veterinary clinics retire an internal plugin. The bot currently answers "done" with no detail, and the lead wants it to echo exactly which plugin went away.

The delete call in the Claude Enterprise Plugins API returns that identifier. With the Python SDK and an Enterprise Admin API key that holds `write:plugins`:

```python
client = anthropic.Anthropic()

deleted_plugin = client.organization.plugins.delete("plugin_01Hq3vX8kZcN2mB7pR4tY9wL")

print(f"plugin_id: {deleted_plugin.plugin_id}")
```

The response is small:

```json
{
  "type": "plugin_deleted",
  "plugin_id": "plugin_01Hq3vX8kZcN2mB7pR4tY9wL",
  "id": "plugin_01Hq3vX8kZcN2mB7pR4tY9wL"
}
```

Both `plugin_id` and `id` hold the same plugin ID, so the bot can quote `deleted_plugin.plugin_id` in its reply. The response carries no name, and the plugin is gone from every read afterward. Deletion is irreversible, so the bot should ask for confirmation before it makes the call.